**Q: My boss suspects a tool like the Operations plugin's capacity-plan skill will just say "hire more people" every time. Is hiring its only recommendation?**

No. In the output template of the capacity-plan skill, part of the Operations plugin in Anthropic's knowledge-work-plugins repository, recommendations are framed as one of four moves: hire, contract, reprioritize or delay. The template also compares the outcomes of three scenarios, which are doing nothing, hiring, and deprioritizing:

```markdown
| Scenario | Outcome |
|---|---|
| Do nothing | [What happens] |
| Hire [X] | [What changes] |
| Deprioritize [Y] | [What frees up] |
```

Hiring therefore appears next to what happens if nothing changes and what frees up if some work is deprioritized.